The deprecated registry of the Model Context Protocol (MCP) is a single page, `docs/specification/draft/deprecated.mdx`, that lists every specification feature currently in the Deprecated state. SEP-2596 (created 2026-04-17, Final) defines it so that an implementer does not have to rebuild the picture from deprecation entries scattered over revision changelogs. A row holds five items: the feature, its deprecation SEP, the revision in which it became Deprecated, the documented migration path, and its earliest removal, which is the first revision in which it is eligible to be removed.